The logs of a hotel booking chatbot, written in C#, show no exceptions, yet a guest reports that one answer stopped short. The developer had assumed that a blocked reply would be thrown as an error and caught with the network failures.

On the Claude API, a safety classifier that stops Claude Opus 5.6 produces a normal response with `stop_reason: "refusal"`. The chatbot therefore has to check `stop_reason` on responses that arrive successfully.

To learn which area was involved, it can read `stop_details.category`, but only some refusals have a category, so the code must cope when there is none. The spelling depends on the language:

| Language | Field |
| --- | --- |
| C#, Go | `StopDetails.Category` |
| Java, PHP | `stopDetails.category` |

For this C# service, `StopDetails.Category` is the field to log whenever it is set.